Before leaving for lunch, Wes, a graduate student, asked Claude to sort a huge Downloads folder and then shut his laptop. Closing the lid put the machine to sleep, and the job needed it awake.

A task started in the Claude desktop app keeps going after the window is closed, and Wes can check on it or answer its questions from the web or the mobile app. When the task works in a folder, an app or the browser on his computer, however, that computer is part of the task. It has to stay on and awake with the desktop app open.

The Keep computer awake setting in Settings stops the computer from idle-sleeping while the app is open. The display can still turn off, and closing the lid still puts the laptop to sleep, so Wes turns the setting on and leaves the lid up.